Errors can appear once more than 50 command batches are waiting in Office. Several workbooks can feed that one queue, because all workbooks in a single Excel instance run in a shared process, and the Claude for M365 pane belonging to each workbook sends its commands there. A machine low on CPU or memory makes matters worse: waits lengthen and Excel may stall or crash.